**Fixing SSH errors during Claude Code plugin installs and updates**

An SSH error can interrupt a plugin install or update in Claude Code, including one started from `/plugin`, the interactive panel you open inside a running session. The remedy is an environment variable that belongs in the shell you start Claude Code from. Set `CLAUDE_CODE_PLUGIN_PREFER_HTTPS=1` there; a Bash or Zsh user can apply it on the launch line itself:

```shell
CLAUDE_CODE_PLUGIN_PREFER_HTTPS=1 claude
```